**Usage, Cost, Logs, Spend limits, and HIPAA compliance: direct-to-Anthropic Console areas**

The **Usage**, **Cost**, **Logs**, and **Spend limits** pages and the **HIPAA compliance** card have something in common in the Claude Console for Claude Platform on AWS: none of them reads or writes through the AWS gateway. That gateway is where IAM actions for Claude Platform on AWS govern access. Requests from these five areas reach Anthropic directly, so IAM action checks are bypassed, as they are for any page or part of a page outside the gateway.